**Q: I installed the Anthropic Python SDK expecting a ready-made agent runtime. Did I grab the wrong thing?**

Possibly. The Anthropic client SDKs, the `ant` CLI, and Anthropic's libraries are for calling the Claude API yourself: your code sends each request and handles each response. If you wanted the surrounding machinery supplied for you, look one level up. Claude Code, the Claude Agent SDK, and Claude Managed Agents provide the agent loop, tool execution, and runtime. Despite the similar name, the Claude Agent SDK is a different product from the client SDKs. The Python SDK may still be useful to you, since the client SDKs also cover Claude Managed Agents in addition to the Messages API.